**Q: `/claude-for-msft-365-install:setup`: what does it do, and what do I end up with?**

It is the setup wizard of the `claude-for-msft-365-install` plugin from the anthropics/financial-services repository. The command has Claude walk an enterprise admin through configuring the Claude Office add-in to call the organization's own cloud instead of Anthropic's API. That work has three parts: provisioning the chosen backend (Google Vertex AI, AWS Bedrock, Azure AI Foundry or an LLM gateway), getting admin consent, and generating the manifest or manifests. The output is a customized `manifest.xml`, which the admin then deploys through the M365 Admin Center.